Preserving the prompt cache is the reason a routed chat in unified Claude keeps one model. Once a conversation has been assigned to Haiku 5.5, Sonnet 5.5, or Opus 5.5, it remains on that model, though a member who wants a different one can switch. This applies to chats started on Auto, the option that runs the model router, which Enterprise plan organizations can use in beta.